**Q: Claude Approvals is suddenly on for our whole organization, and every admin says they didn't touch it. How is that possible?**

Check the actor on `claude_code_approvals_org_settings_updated` in the Claude Compliance API (`GET /v1/compliance/activities`). This activity records Claude Approvals being set to on or off for the entire Claude organization, and the actor tells you how it happened. If the actor is a person, that person set it in the organization's settings. A `system_actor` means that a policy file in one of the organization's repositories turned it on, which would fit your situation. An `anthropic_actor` means Anthropic staff turned it off. Those last two cases occur only where the organization had no saved value for the setting.